Ingrid's database server hides its `query` and `list_tables` tools until someone calls `connect_database()`, after which they appear in the tool menu. She designed it that way to stop queries from running before a connection exists.

SEP-2567 (created 2026-03-11, status Final) no longer permits this in the Model Context Protocol (MCP), because `tools/list` results must not change as a side effect of other requests. An explicit state handle, an identifier returned by one tool and passed to others, gives the same effect. Ingrid's server should list `query` and `list_tables` unconditionally, have `connect_database()` return a `connection_id`, and have both tools take that `connection_id` as an argument. The dependency then lives in each tool's input schema and description rather than in the list result. A `query` call without a valid `connection_id` fails with an error directing the model to call `connect_database()` first.